**Tracing `Mcp-Param-Region` back to its tool schema**

A Model Context Protocol (MCP) request over Streamable HTTP, revision 2026-07-28, calls the tool `execute_sql` with two arguments, and only one of them also shows up as a header:

```http
Mcp-Method: tools/call
Mcp-Name: execute_sql
Mcp-Param-Region: us-west1
```

```json
"arguments": {
  "region": "us-west1",
  "query": "SELECT * FROM users"
}
```

The value `us-west1` is copied, not moved, so it appears in both places. No header exists for `query`, because its schema carries no annotation. The extra header comes from the tool's `inputSchema`, where `region` is a string property annotated with `"x-mcp-header": "Region"`.